**Q: My error handler matches on "requires a model that supports per-turn effort" to detect unsupported models. Will the same check work on Amazon Bedrock?**

No, Bedrock words it differently. Per-message effort is the beta feature that changes Claude's effort level mid-conversation with a `system` message. Models that lack it, such as Claude Fable 5, normally return the 400 error `output_config.effort requires a model that supports per-turn effort; this model does not`.

On Amazon Bedrock, those models return a 400 with `Extra inputs are not permitted` instead. Claude Opus 5 returns that error on Bedrock too, even though it supports per-message effort on the Claude API. The wording overlaps with the error for a missing `mid-conversation-output-config-2026-07-01` beta header, so check the model as well as the beta value.